**Recognizing an ID such as `anthropic.claude-sonnet-5`**

An identifier that starts with `anthropic.` and ends without a version suffix, like `anthropic.claude-haiku-4-5` or `anthropic.claude-sonnet-5`, has the form used by Mantle. Mantle is the Amazon Bedrock endpoint that serves Claude models through the native Anthropic API shape, and Claude Code addresses its models with these IDs. Which of them a given account can call is determined by the access granted to the organization, so a team should use IDs for models it has been granted.